**Q: I've just inherited a dispute with years of emails and contracts, and I need to work out what happened when. Does Anthropic's claude-for-legal repository have anything for that?**

Yes. The litigation-legal plugin in the GitHub repository anthropics/claude-for-legal includes a skill called chronology. It builds a litigation timeline, or updates an existing one, from the document sources declared in the plugin's configuration and from whatever you upload. The skill has Claude extract dated events, remove duplicates, and tag each event by its significance under the matter theory. It is meant for requests to build a chronology from a production or a matter file, including phrasings such as "chron from the production" or "what happened when". As with every output of the plugin, the result is a draft for attorney review.